Marcus is building an assistant for a sales team. People will ask it open questions about their Zoom data, and the assistant should decide for itself which tool to call for each one. His habit is to wire up raw REST calls first.

According to the `zoom-general` skill in the partner-built Zoom plugin for Claude, his case goes to `zoom-mcp`. The skill routes there when an AI agent chooses tools dynamically or when cross-platform AI tool interoperability is needed, giving the reason that MCP is optimized for dynamic tool discovery and agentic workflows. It also warns not to force raw REST-first routing when the task is AI-agent tool orchestration, which describes what Marcus is doing. The REST skill, `zoom-rest-api`, remains the route for deterministic jobs such as scheduled reporting or user configuration.